A ferry operator's passenger-notice agents run on self-hosted Claude Managed Agents in Azure. The plan on the whiteboard reads: reuse the key vault that the website already uses, and keep the agent server inside names that start with `cma-server-prod--`.

The naming won't limit access. An Azure role covers a whole key vault, not a prefix. The deployment therefore needs a key vault of its own, and that key vault must use Azure role-based access control.

Point the server's settings file at the new one:

```yaml
secret_store:
  type: azure_key_vault
  vault_url: https://my-vault.vault.azure.net
  prefix: cma-server-prod--
```

The server then writes the secret of each new vault credential (a stored secret that agents use) to Azure Key Vault. It authenticates with Microsoft Entra ID, as it does for Microsoft Foundry. If `vault_url` changes later, the server can't find earlier secrets until the old value is restored.